A security fix can open an attack path of its own, or it can leave another route to the original exploit in place. The Claude Security plugin for Claude Code has a fresh reviewer challenge each diff on exactly those two points, alongside an independent verifier. Its patch specification rules out showing users a "tested" or "untested" label as the mark of trust. What the user always sees instead is the label describing that two-agent review: verified by a panel of agents.